`tunnel.connectTokenSecret` and `tunnel.tokenVersion` are the two Helm values used to move a Claude Enterprise MCP tunnel install to a new connect token, and each fits one way of managing the Secret. Change `tunnel.connectTokenSecret` when you create the token's Secret yourself: store the token in a new Secret and set its name there. Change `tunnel.tokenVersion` when a secrets tool writes the token. In that case the Secret stays, you confirm that it holds the new token, and any new value restarts the pods once you apply the change.